**The `thinking-binding-controls-2026-08-01` beta header**

`thinking-binding-controls-2026-08-01` is the `anthropic-beta` value that turns on the `input_transformations` array in beta Messages API responses. That array reports input blocks the API removed, along with blocks that failed a binding check and were kept. Once the header is set, models that support extended thinking return the array on every response, using `[]` when there is nothing to report. Leaving the header off does not prevent removals: the API can still drop blocks from the prompt, and it will not report them.

```
POST /v1/messages
anthropic-beta: thinking-binding-controls-2026-08-01
```